**Briefing: adopting the tool runner in a C# service**

A .NET team that wants Claude to call its functions can use the tool runner in the Anthropic C# SDK. It is a beta helper that handles the agentic loop (the repeated exchange of tool calls and tool results), error wrapping and type safety, which removes the need for hand-written conversation management. C# is one of seven SDKs that have it, alongside Python, TypeScript, Go, Java, PHP and Ruby.

A C# tool is a `BetaRunnableTool` with two main parts: a `Definition` holding a JSON schema for the input, and a `Run` delegate invoked when Claude calls the tool.

```csharp
var getWeatherTool = new BetaRunnableTool
{
    Name = "get_weather",
    Definition = new BetaTool
    {
        Name = "get_weather",
        Description = "Get the current weather in a given location.",
        InputSchema = new InputSchema
        {
            Properties = new Dictionary<string, JsonElement>
            {
                ["location"] = JsonSerializer.SerializeToElement(
                    new { type = "string", description = "The city and state, e.g. San Francisco, CA" }
                ),
            },
            Required = ["location"],
        },
    },
    Run = (toolUse, _) =>
    {
        var location = toolUse.Input["location"].GetString();
        return Task.FromResult<BetaToolResultBlockParamContent>(
            $"Weather in {location}: 20°C, sunny"
        );
    },
};
```

The service can use any of the twenty models that the tool runner supports: `claude-fable-5-2`, `claude-mythos-5-2`, `claude-fable-5-1`, `claude-mythos-5-1`, `claude-fable-5`, `claude-mythos-5`, `claude-mythos-preview`, `claude-opus-5-6`, `claude-opus-5-5`, `claude-opus-5`, `claude-sonnet-5-6`, `claude-sonnet-5-5`, `claude-sonnet-5`, `claude-haiku-5-5`, `claude-haiku-4-5-20251001`, `claude-opus-4-8`, `claude-opus-4-7`, `claude-opus-4-6`, `claude-sonnet-4-6` and `claude-opus-4-5-20251101`.